**Checking volunteers' archive lists before saving them**

Volunteers at a genealogy society edit which archive sites their research agent may or may not visit. The developer wants the form to catch mistakes before calling the API.

Claude Managed Agents applies one set of rules to `allowed_domains` (the only hosts a tool can reach) and `blocked_domains` (hosts it cannot reach) on `web_search` and `web_fetch` config entries. An entry carries at most one of the two lists. A list holds 1 to 64 domains, each 1 to 255 characters, with no domain repeated. A Python pre-check for those rules:

```python
def list_ok(domains):
    return (
        1 <= len(domains) <= 64
        and all(1 <= len(d) <= 255 for d in domains)
        and len({d.lower() for d in domains}) == len(domains)
    )
```

The form should also offer "allow" or "block" per tool as an either-or choice. An entry with both gets a 400 that includes `Only one of allowed_domains or blocked_domains may be set.`